An IT coordinator at an engineering consultancy is drafting a device policy for Claude Desktop. Her checklist has three open items: whether the app discovers models, how the company's plugins are configured, and what rules apply to the tools built into the app. Each item matches a managed key that Claude Desktop v1.8089.0 (2026-05-19) added, deployed through MDM by plist or registry.

- `modelDiscoveryEnabled` is a boolean for model discovery.
- `orgPluginSettings` is an object for organization plugin settings.
- `builtinToolPolicy` is an object for the built-in tool policy.

A later change affects the second key. In v1.21459.0 (2026-07-14), `orgPluginSettings[].tools.permission` began to accept the value `ask-session`. In that release the value behaved as `ask`, with a prompt on every use, because the once-per-session approval flow was not yet enabled.